**Getting the current settings inside a Claude Code mod's hook**

Before editing settings, a mod's `settings.read` handler needs to know what they currently are, and awaiting `next(e)` provides that. A missing `value` in the result signals a refusal: a hook later in the chain answered `{ deny }`, which your hook should pass back as it is. Otherwise the result is `{ value }`, holding a later hook's own `value` if one was returned, a single source's settings if the request named one in `e.source`, or the merged settings.

```javascript
on('settings.read', async ($, e, next) => {
  const read = await next(e)
  if (!read.value) return read // a later hook refused
  return { value: { ...read.value } }
})
```